Single sign-on token expiry closes event streams in self-hosted Claude Managed Agents releases after 0.17.0. The stream ends 1 minute after the token expires. The agent's turn continues, and the client receives no error. A client should reconnect with a fresh token and then list past events to recover whatever it missed while disconnected.